**Got `schema_enforcement_failed` as a stop reason from Claude Sonnet 5.6. Never seen it before. What now?**

That stop reason is new with Claude Sonnet 5.6 compared with the Sonnet and Haiku models you'd migrate from. It can show up in the rare case where a response fails to match your schema, and it applies to both structured outputs and strict tool use (tools marked `strict: true`).

Throw the response away and retry the request, with a cap on the number of attempts. Check the stop reason before using any output so a mismatched response doesn't get through. Amazon Bedrock behaves differently: it returns an error in this situation instead of the stop reason, so code running there has to handle it as an error.